# Questions and Answers: Suggestions and Tasks in Promptless

**What is Promptless?**
It is a plugin that appears on the Claude marketplace, at claude.com/marketplace/plugins/promptless, under the tagline "Search, read, and edit your documentation."

**Why connect it to Claude?**
The listing's stated purpose is keeping documentation accurate and up to date while the user stays in the conversation with Claude.

**Does the plugin have tools for suggestions?**
Yes. Four tool names refer to them: `search_suggestions`, `get_suggestion_diff`, `update_suggestion` and `close_suggestion`. Read in that order, the names cover finding suggestions, retrieving the diff (the set of differences) for one, updating it and closing it. The plugin also includes a tool called `request_changes`.

**Which tools deal with tasks?**
There are six. `submit_documentation_task` is named for handing in a task. `get_task_status`, `list_recent_tasks` and `wait_for_task_update` are named for checking on tasks. `send_task_message` and `answer_task_question` are named for communicating about a task.

**How can the two sets be told apart?**
The noun in the name is the guide. All six task tools contain "task" or "tasks," and the four suggestion tools contain "suggestion" or "suggestions." `request_changes` contains neither word.

**Is there a tool for waiting on a task, separate from checking it?**
The Promptless plugin lists both: `get_task_status` and `wait_for_task_update` are distinct tools.